Comparing two different follow-ups to the same Claude reply can't be done by continuing that reply twice. On a Claude API message thread (beta), a response `id` is good for one continuation, and the next request always builds on the latest `id`. For the alternative follow-up, or for a corrected version of an earlier message, send the full conversation as you want it, with `system` and `tools`, using `"thread": {"type": "create"}`. The original thread can't be changed in place because threads are append-only.